**Which kinds of Anthropic organization can call the Spend Limits API? All of them?**

No, just one kind. The Spend Limits API, which sets a spend limit on individual members and handles their requests for a higher one, is available only to Claude Enterprise organizations. Being on a Claude Enterprise plan is a prerequisite for every endpoint it has. A Claude Platform organization, meaning one that you manage in the Claude Console, has no access to it. Check which type of organization you are working with before writing any code. If it is a Claude Enterprise one, the next thing you need is an Enterprise Admin API key, which the organization's primary owner creates in claude.ai.